# Design note: two organizations when customer traffic includes PHI

**Context.** Protected health information (PHI) is kept out of Enterprise Frontier Safeguards (EFS). A platform that offers EFS, and whose customer traffic includes PHI, separates that traffic at the organization level.

**Layout.**

| Organization | Traffic | EFS |
| --- | --- | --- |
| Current organization | Continues to carry traffic with PHI | Doesn't get EFS |
| Second organization | Carries traffic without PHI | Set up here |

The second organization is set to **Customer use**. It is also distinct from your internal organization, which can't serve as the second one.

**Obtaining the second organization.** Look in the Verification Portal first. If it offers an organization for customer use, create or link the second organization there. If it doesn't, ask your Anthropic account team. Accept the terms, and then both EFS setup and customer onboarding take place in the second organization.

**Credentials for onboarding.** Onboarding consists of user profile calls and eligibility list calls. Under this layout they are made in the second organization, and a credential for any of its workspaces works. A developer on their own machine uses CLI sign-in. An automated workload uses a Workload Identity Federation token with the `workspace:developer` scope.

**Routing.** Messages API requests follow their credentials, each passing through the workspace its credential acts on. Non-PHI traffic meant for EFS needs a credential that acts on the EFS workspace in the second organization, because a request sent through a different workspace can succeed without EFS.